A log-analysis product has a home-made throttle that counts requests per model family: one counter for everything named Fable, another for everything named Mythos. The team is adding the 5.2 models and needs to know whether those counters still match Claude's rate limits.

Only one does. Claude Fable 5.2 has a rate limit of its own, separate from the combined limit shared by Claude Fable 5.1 and Claude Fable 5. The throttle therefore needs a new counter for `claude-fable-5-2`, and its traffic doesn't draw down the limit of the two older Fable models.

Mythos is pooled. Claude Mythos 5.2 shares a single combined limit with Claude Mythos 5.1 and Claude Mythos 5, so `claude-mythos-5-2` belongs in the existing Mythos counter. Running old and new Mythos versions side by side during a migration uses up the same allowance.